A developer at a legal research startup has an agent review several hundred contracts, and she sees that no more than 64 are being worked on at any moment. She searches for a concurrency setting to raise. Her agent runs on Claude Managed Agents (beta, header `managed-agents-2026-04-01`) with dynamic workflows, where the agent starts a workflow run to handle work with many pieces, using threads that each have their own context.

No such setting exists. Limits on workflow runs are set by the server and are not configurable. Today at most 64 threads work at once in one run, and the run creates no more until one finishes. What she sees is expected behavior. The API doesn't promise the number 64, so her progress display and time estimates should not hard-code it.